Expertise that once sat with a few operators now reaches every user of Runway Agent, according to Anthropic's case study on Runway. The mechanism is the skill: a record of best practices and a quality bar for a particular kind of output, which guides Claude. Runway's own Technical Artists author them, none ships until it has been tested against those artists' standards, and an improvement to one carries over to all sessions that rely on it.